Skill authors who need longer metadata than a self-hosted Claude Managed Agents server permits by default depend on two limits that the operator can change. In a `SKILL.md` file, the `description` may run to `1024` characters and the `name` to `64` unless those limits are adjusted, and the name limit can't go above `255`. The description length is controlled by `skills.max_description_chars` and the name length by `skills.max_name_chars`, with the environment variables `CMA_SKILLS__MAX_DESCRIPTION_CHARS` and `CMA_SKILLS__MAX_NAME_CHARS`.